**Q: How is a blog post from `/draft-content` supposed to be structured?**

A: In the marketing plugin of Anthropic's anthropics/knowledge-work-plugins repository, the draft-content skill asks for 2-3 headline options, followed by an introduction that opens with a hook: a question, a statistic, a bold statement or a story. The body has 3-5 organized sections with descriptive subheadings, each carrying supporting points, examples or data references. A conclusion with a clear call to action ends the post. For search engine optimization, the skill tells Claude to suggest a primary keyword, include it in the headline and first paragraph, and use related keywords in the subheadings.